RIA Sign is a plugin listed in the Claude marketplace for electronic document signing via WhatsApp. Once it is added to Claude, a user can send documents out for electronic signature and follow their progress from within Claude. Its marketplace listing sums up the plugin in one line: "Electronic document signing via WhatsApp".